For Azure workloads to request Microsoft Entra tokens that they can exchange for Claude API access, the audience has to resolve in the tenant. That takes an app registration (named `claude-api-federation` here), an `api://` identifier URI with token version 2, and a service principal, which is the piece that makes the audience resolve. Three `az ad` commands in bash produce them.

```bash
# App registration
APP_ID=$(az ad app create --display-name claude-api-federation --query appId -o tsv)

# Identifier URI and v2.0 tokens
az ad app update --id "$APP_ID" \
  --identifier-uris "api://$APP_ID" \
  --set api.requestedAccessTokenVersion=2

# Service principal
az ad sp create --id "$APP_ID"
```